Beatriz manages a warehouse shift and dreads corrections to shared documents, since each fix usually spawns a new copy and half the crew keeps reading the old one. Her team's loading-dock status page, which Claude published from their Slack channel, shows the wrong bay for a delivery.

Claude Tag avoids the duplicate-copy problem. Beatriz starts a comment on the wrong entry and sends it with **Send to Claude** or mentions `@claude` in it. Because the comment asks for a change, Claude edits the page and publishes the update to the same link, so everyone with the page open sees it. Beatriz has no new address to hand out.

This applies to pages that Claude published from a channel or a thread in a channel. For a page made in a direct message, she would ask for the change in that conversation.